**Questions and answers: getting the scVI-Tools skill bundle in Claude.ai**

*Who is the scVI-Tools skill bundle meant for?*
It is a Claude skill, named scvi-tools, for scientists who analyze single-cell data. That includes spatial, epigenetic and scRNA data. It suits those who want to use the deep learning methods in scvi-tools without reading through extensive documentation first.

*How does an individual Claude.ai user add it?*
The user downloads the ZIP file for the scvi-tools skill. Next, the user opens skills in Claude and selects Add, then chooses the upload option and selects the skill ZIP file.

*What if skills or the Add option do not appear?*
The setting to look for is code execution. The user searches Settings for "Code execution" and makes sure that it is turned on. On a Team or Enterprise plan the step is different: the user contacts their team admin.

*How does an Organization Owner add it?*
This route applies to Team and Enterprise plans. With the switches for skills and code execution both on in Organization settings, the owner opens the organization's skills and plugins, selects the add button at the top, and uploads the downloaded skill ZIP file.

*How do the two routes differ?*
Both end with an upload of the scvi-tools ZIP file, but they start in different places. An individual user works from skills in Claude and its Add option. An Organization Owner works from the organization's skills and plugins and the add button at the top.